**Timeline: Zoom Meeting Data from Lookup to Final Report**

The partner-built Zoom plugin for Claude, in anthropics/knowledge-work-plugins, describes one pattern for live data and another for historical data. The live one uses RTMS, a WebSocket channel for a meeting's media and events; the historical one uses the Reports API. Placed in time order, their steps fall as follows.

**First: look up the meeting.** Both patterns begin with `GET /meetings/{meetingId}` under `https://api.zoom.us/v2`, sent with a Bearer access token.

**Next: the start signal.** An RTMS bot waits for the `meeting.rtms_started` webhook, which the plugin's guide says carries `rtmsSessionID` and `meetingUUID`. The sample route, `POST /webhooks/zoom`, takes the two values from `payload.object`, passes them to `connectToRTMS(rtmsSessionID, meetingUUID)` and returns status 200.

**Then: connection.** The bot connects to the RTMS WebSocket and subscribes to media such as audio, video, transcript and chat.

**During the meeting.** Audio chunks, video frames and transcripts stream in, together with speaking status and join or leave events. In the sample, where `message` is the parsed JSON, transcript text comes from `message.data.text`, chat from `message.data.message` and participant names from `message.data.user_name`. Audio is forwarded for processing as `message.data`.

**At the end.** Code following the Reports pattern cannot fetch its report earlier than this point. It typically detects the end by polling or by waiting for the `meeting.ended` webhook.

**Afterwards.** `/past_meetings/{meetingId}` gives past meeting details, and `/report/meetings/{meetingId}/participants` gives the detailed participant report, both with the same Bearer authentication. The sample takes the list from `response.data.participants` and reads `name` and `duration` for each entry.